**Briefing for Budget Owners: What Did the Claude API Cost Pass Actually Change?**

If you pay for a team's Claude API usage, the report from `/claude-api cost-optimize` tells you which savings are proven and which are still on paper. The place to look is the list of code changes, called diffs. Each diff covers exactly one *lever*, meaning one way of cutting cost, so any effect on spend or quality can be traced to a single cause.

Every diff carries one of three tags: *applied and measured*, *proposed*, or *needs an eval*. An eval is a test of output quality that yields a pass rate.

A diff can be *applied and measured* only if the user approved the measurement runs. For such a diff, you get the expected cost per task beside the measured cost per task, and a statement of whether the pass rate held. Cost per task is the unit because a cheaper attempt that fails still bills its tokens, and then the retry bills too.

Diffs with the other two tags have not been applied. A lever stays a proposal when its runs weren't approved, and the same holds for a tradeoff lever that still lacks an eval. Tradeoffs, such as budgets, effort and model choice, give up some capability in exchange for lower cost. A proposal shows two things together: the savings expected and the quality cost that has been published for that lever. Read both before approving it.

You may also receive a report with no diffs. When no lever clears the ranking floor, the threshold that a lever must pass, the changes deliverable is "no changes recommended." That counts as a successful pass, and the report should say so plainly instead of manufacturing a lever. The closing section then states this result in place of a measurement budget ask or an eval prerequisite.